**`Dictation error: The microphone stopped sending audio`**

`Dictation error: The microphone stopped sending audio` is a voice dictation error in the Claude Code VS Code extension. Voice dictation is the feature that transcribes speech into the prompt. When this error appears, any words that were already recognized stay in the extension's prompt box, and they aren't sent. To try again, click the microphone button.